**Questions and answers: GAAP notes in the financial-statements skill**

These answers reflect the reference material in the financial-statements skill of Anthropic's finance plugin (anthropics/knowledge-work-plugins). The skill does not provide financial advice, and qualified financial professionals should review statements before reporting or filing.

*How can expenses be classified?*
Under ASC 220 / IAS 1, they can be grouped by nature, such as materials, labor and depreciation, or by function: cost of goods sold (COGS), research and development (R&D), sales and marketing (S&M), and general and administrative (G&A). US companies more commonly use function, which requires disclosing depreciation, amortization and employee benefit costs by nature in the notes.

*Where do stock-based compensation and restructuring charges go?*
Stock-based compensation (SBC) is classified within R&D, S&M and G&A, with total SBC disclosed in notes. Restructuring charges are presented separately if material, or kept in operating expenses with note disclosure.

*Must revenue be broken down?*
Yes. The skill notes that ASC 606 requires disaggregation into categories depicting how economic factors affect the nature, amount, timing and uncertainty of revenue.

*How are non-GAAP measures handled?*
If presented, as is common in earnings releases, they need clear labels and a reconciliation to GAAP.

*What makes an asset or liability current?*
Under ASC 210 / IAS 1, the balance sheet distinguishes current from non-current. An item is current when it is expected to be realized, consumed or settled within 12 months, or the operating cycle if longer. Listing the most liquid assets first is standard US practice.

*How are receivables, property, goodwill and leases treated?*
Accounts receivable appears net of the allowance for credit losses (ASC 326), and property and equipment net of accumulated depreciation. Goodwill gets an annual impairment test and is not amortized (ASC 350). Right-of-use assets and lease liabilities are recognized for operating and finance leases (ASC 842).